**Finding Confluence pages, blog posts, attachments and comments**

To look up pages, blog posts, attachments or comments in Confluence Cloud, write a query in Confluence Query Language and pass it as the mandatory `cql` parameter of `GET /rest/api/content/search`. The `expand` values that the confluence plugin's API reference (Anthropic's claude-tag-plugins repository) calls useful are `space`, `version`, `body.view`, `body.storage`, `history`, `metadata.labels`, `ancestors` and `children.page`. The call also accepts `cursor`, `limit` and `cqlcontext`, a JSON value shaped `{"spaceKey","contentId","contentStatuses"}`. Pagination works by requesting the link in `_links.next`.